An in-house product counsel finished her setup weeks ago. Yesterday her IT team fixed one of the data connections, and she wants the tool's record of what works to be current without answering all the setup questions again.

The `regulatory-legal` plugin in anthropics/claude-for-legal covers this with a flag on its `cold-start-interview` skill:

```
/regulatory-legal:cold-start-interview --check-integrations
```

Given `--check-integrations`, the skill tells Claude to skip the interview. Claude re-runs only the Part 0 `What's connected?` check and then rewrites the `## Available integrations` table in `~/.claude/plugins/config/claude-for-legal/regulatory-legal/CLAUDE.md`. The questions about which regulators she watches, where her policies live and what she considers material are not asked again. The flag exists for re-checking which connectors are actually responding, while `--redo` is the one for reconfiguring.